An engineering director at an online retailer has just watched her teams replace a set of specialist agents with a single agent. The billing, shipping and returns teams each used to own their own agent. Now they all share one, and she has to decide who is allowed to change what.

Anthropic's single agent loop kit, a starter kit for that kind of consolidation, recommends a division for keeping the result healthy. One small team owns the system prompt and the shared eval, the test tasks that score the whole system. Each domain team owns its own skills, which the agent loads on demand.

Applied here, a small central group would hold the prompt and the eval, while billing, shipping and returns each look after their skills. The kit's step file `skill/steps/05-upkeep.md` covers settling ownership, along with shrinking the prompt and pruning skills.